**When a verifier agent can't decide whether a finding is true, which way should it lean?**

Toward rejecting it. In the Python orchestration mode example for Claude Platform, parallel subagents do the work and a second wave of subagents checks each result. The function `verify_prompt_for(subtask, result)` writes their instructions, and those instructions are adversarial: try to refute the result, re-derive its claims with bash instead of trusting them, look for contradicting evidence, and default to refuted when uncertain.

Each verifier finishes by calling the `report_findings` tool with a summary in one of two forms, `refuted: <why>` or `confirmed: <why>`. The verdict has to cite the file:line or the command output that decided it. Note that the example's bash tool runs model-written commands on your machine with no sandbox.